**Troubleshooting: "We have ZDR, so why might some Claude data still be retained?"**

Zero data retention (ZDR) is Anthropic's arrangement under which prompts and responses are not stored at rest after the API response comes back, except to comply with law or combat misuse. If you use Claude Code or related products and doubt that your usage is covered, check these causes.

**The API keys come from a newer organization.** Claude Code with pay-as-you-go API keys is covered when the Commercial organization behind those keys has a Legacy ZDR (legacy zero data retention) arrangement for the Claude API. Enablement is per organization. If someone created a second organization under the same account and issued keys from it, the first organization's ZDR did not carry over. *Fix:* ask your Anthropic account team to enable ZDR for the new organization.

**Metrics logging is on in Claude Code.** With metrics logging enabled, productivity data, such as usage statistics, is exempt from ZDR, and it may be retained. *What to do:* treat this as an expected exemption and account for it when describing your coverage.

**The work happened in Claude for Excel.** That product does not currently support ZDR. *What to do:* leave it off any list of ZDR-covered tools.

**A chat or session was flagged.** Under any arrangement, Anthropic may retain data that the law requires it to keep or that its automated trust and safety systems flag. Inputs and outputs from a flagged chat or session may be kept for up to 2 years.